**The report-builder rule of thumb for revenue sources**

The report-builder skill in Anthropic's Small Business plugin has a rule of thumb for deciding which connected system a revenue figure comes from. The books are the revenue source when they are connected. Payment processors supply fees and timing, and storefronts supply product-level splits. For a business using QuickBooks, Stripe and Shopify, the skill's example takes revenue from QuickBooks alone. The rule keeps a sale that appears in several systems from being counted more than once.